The Adobe Workfront plugin for Claude includes two approval reminder tools, `approvals_send_reminder_to_participants` and `approvals_send_reminder_to_undecided`. Both names share the stem `approvals_send_reminder_to_` and differ in the recipients they name: participants in the first case and the undecided in the second. The pair appears among the tools on the plugin's page in the Claude marketplace.